An agent, as Claude Academy's course on Claude with Google Cloud's Vertex AI describes it, is built from two inputs: a goal and a set of tools. The developer does not define a rigid sequence of steps. Both inputs feed into Claude, and Claude produces a plan for using the tools to achieve the goal, working out for itself how to combine them. This differs from a workflow, where the steps are structured ahead of time.